A finance analyst at a mid-sized company is preparing the monthly review of AI costs. Her manager wants two numbers for every person in the organization: the cap that actually applies to them, and how much they have used so far in the current period.

The Claude API has an endpoint for this, called List Effective Spend Limits. It lists each member's effective spend limit together with that member's period-to-date spend, meaning the amount spent so far in the period. Because it returns both figures for each member, it covers the two columns her manager asked for.

She asks an engineer to send a GET request to this path:

```
GET /v1/organizations/spend_limits/effective
```

The engineer finds the endpoint documented in the beta organization part of the Claude API reference on platform.claude.com, on the page titled Effective under spend limits.